**Fixing `timed out after 5000 ms` in a Claude Code mod test**

Aiko wrote a puzzle solver as a Claude Code mod, plugin code that adds hooks to Claude Code's events. Her TypeScript test of the hardest puzzle takes about seven seconds of real computation, and `claude plugin test` reports `timed out after 5000 ms`.

A test in the `claude-code/testing` kit has a timeout of 5000 milliseconds by default, and a test that runs past its timeout fails with that kind of error. The `timeoutMs` option changes the limit. It is given in milliseconds, inside an object placed between the test's name and its body:

```typescript
test('solves the hard puzzle', { timeoutMs: 10000 }, async ($, on) => {
  const answer = await $.command.run({ command: 'solve', args: 'hard' })
  expect(answer.text).toBe('solved')
})
```

This test now has 10 seconds to finish.